# Where thinking can be turned off: platforms and Claude models

Turning off thinking makes Claude answer without reasoning first. It is a Messages API feature, controlled by `thinking.type`, and the list of models that offer it narrows on two of the platforms.

The widest coverage, ten models, applies to the Claude API, Amazon Bedrock (bedrock-runtime), Claude Platform on AWS, Claude Models on Google Cloud in both its Anthropic managed and Google managed forms, and Microsoft Foundry (hosted on Anthropic). The table calls these the full group. Amazon Bedrock, which is listed apart from bedrock-runtime, covers seven models. Microsoft Foundry (hosted on Azure) covers six.

| Model | Full group | Amazon Bedrock | Microsoft Foundry (hosted on Azure) |
| --- | --- | --- | --- |
| Claude Opus 5 | Yes | Yes | Yes |
| Claude Opus 4.8 | Yes | Yes | Yes |
| Claude Opus 4.7 | Yes | Yes | Not listed |
| Claude Opus 4.6 | Yes | Not listed | Not listed |
| Claude Opus 4.5 | Yes | Not listed | Not listed |
| Claude Sonnet 5.5 | Yes | Yes | Yes |
| Claude Sonnet 5 | Yes | Yes | Yes |
| Claude Sonnet 4.6 | Yes | Not listed | Not listed |
| Claude Haiku 5.5 | Yes | Yes | Yes |
| Claude Haiku 4.5 | Yes | Yes | Yes |

Three of these models come with conditions that are identical on every platform above. For Claude Opus 5 and Claude Haiku 5.5 the value is `disabled`, and effort may not exceed `high`. For Claude Sonnet 5.5 the value is `between_tools`, which removes up-front thinking, under the same `high` effort ceiling.